Colocation, as practiced by Anthropic's data team, means keeping nearly all data code in a single repo: modeling, the semantic layer (compiled metric and dimension definitions), reference docs and canonical dashboard definitions. CI checks protect integrity across those layers. If a modeling change would break a downstream dashboard or invalidate a documented metric, CI flags it and the fix ships in the same PR. The team's June 3, 2026 article on self-service analytics with Claude calls colocation its main defense against constantly changing data models and business logic.